KERNEL uses environment variables in Claude Managed Agents vaults to connect its agent securely to the databases where it tracks usage and customer conversations. According to KERNEL, the agent pulls 30 days of daily usage in seconds, flags surges as they happen, and helps the team confirm with customers that the activity is intended.